**Q: New to the Anthropic Python SDK here. We have a Claude Tag allow entry and want it to block its hosts completely. What does that call look like?**

Call `update` on the Bundle's domains resource. The Claude Tag API is in beta and open to Claude Enterprise organizations only.

```python
client = anthropic.Anthropic()

domain = client.beta.organization.claude_tag.bundles.domains.update(
    "apr_01Tk7mWb4XcQ9dF2yLs8Vn3e",
    bundle_id="capp_011CZkZjLP1cWxj5EtMmdgbq",
    match={"ports": None, "methods": None, "path_patterns": None},
    action={"type": "block"},
)

print(domain.action.type)
```

The domain entry's ID, which starts with `apr_`, goes first as a positional argument, while `bundle_id` is passed by keyword. A switch between allow and block requires `ports`, `methods`, and `path_patterns` in the same request, and with all three set to `None` here, the block covers every request to the entry's hosts. Printing `domain.action.type` shows the new action. Substitute your own IDs.